**After a dropped stream I look at the last idle event for pending calls. Is that enough?**

With async tools in Claude Managed Agents, no. A call can wait on you while the session is `running`, so the latest idle might not list it. Find such calls in the event history (`client.beta.sessions.events.list(session.id)` in Python) and keep a set of handled event IDs so nothing starts twice.

A process restart empties an in-memory set, and the history also lists calls that were already answered. Check your own record before starting anything. For a call you recorded, send its result once you have it. If the work was lost, send an error result that says the outcome is unknown.